**`CLAUDE_CONFIG_DIR` and a leading `~` in Claude Code**

`CLAUDE_CONFIG_DIR`, which names Claude Code's config folder, does not have a `~` at the start of its value expanded. The result is that each project gets its own config folder. Claude Code 2.1.352 added a warning that appears at startup when the value of `CLAUDE_CONFIG_DIR` begins with `~`.